Getting what a customer says on a call to the right team can be done by interpretation instead of fixed keyword rules. A mentioned feature gap is pulled out as a snippet and delivered to the product team's tracking system, while a sentiment or keyword pointing to churn risk alerts Customer Success. The interpreting is done by Claude, and the routing is done by the platform around it, which is Attention's AI sales platform as Anthropic's case study describes it.